**Injecting custom video as a virtual camera with the Zoom Video SDK on Windows**

When an app wants to supply its own video frames as a virtual camera in a Zoom Video SDK session on Windows, it implements `IZoomVideoSDKVideoSource`, creates YUV frames, and delivers them by calling `sendVideoFrame()`. Controlling the frame rate is another part of the task. Zoom's official example of this video injection is the sample VSDK_sendRawVideo, listed in the Zoom plugin within Anthropic's knowledge-work-plugins repository.